# Briefing: Zoom Phone SMS and Report Scopes

**Subject.** The Zoom plugin for Claude (anthropics/knowledge-work-plugins) carries a granular scopes reference, `granular-scopes.md`, in its OAuth skill. Granular scopes are the OAuth permission strings tied to individual Zoom API endpoints. This briefing covers the Zoom Phone SMS endpoints and the Zoom Phone report endpoints.

**Sessions.** Three SMS endpoints rely on `phone:read:sms_session`: "List user's SMS sessions in descending order", "Sync SMS by session ID" and "Get SMS session details". A second scope, `phone:read:list_sms_sessions`, belongs to "Get user's SMS sessions" and "Get account's SMS sessions". Both session scopes are given without a suffix, with `:admin` and with `:master`. The endpoint whose name starts with "List" is therefore on the singular `sms_session` scope, while the two "Get … SMS sessions" endpoints are on the `list_` scope.

**Messages.** "Get SMS by message ID" uses `phone:read:sms_message` in unsuffixed, `:admin` and `:master` forms. According to the plugin's reference, "Post SMS message" is also on a read scope, `phone:read:sms_message` or `phone:read:sms_message:admin`, and no `:master` variant is shown for it.

**Reports.** Charges for text messages are reported through a different group. The SMS/MMS charges usage report needs `phone:read:sms_charges`. The other three reports have their own read scopes: `phone:read:fax_charges` for the fax charges usage report, `phone:read:call_charges` for the call charges usage report and `phone:read:operation_logs` for the operation logs report. All four report scopes are listed only as `:admin` or `:master`, with no bare form.